Tomás, an account manager, wants Claude's help rehearsing a conversation about his own career plans. He is about to ask in the sales team's Slack channel, where he normally tags Claude, and he guesses that few colleagues open threads they didn't start.

That guess is unsafe with Claude Tag, the product that lets people tag Claude in from Slack. Users should assume that everyone in the channel can read the thread, and this includes the thread's checklist and its results. The openness is intended: team work belongs where colleagues can see it, steer it and build on it. Anything personal goes in a direct message (DM) instead. Tomás should keep using the channel for account plans and proposals, and move the career conversation to a DM.